An explained instruction is a rule that carries its reason, and on current Claude models (Claude 4.6 and later models and Claude Haiku 4.5) it is more effective than a bare rule. A formatting preference shows the contrast. This prompt is less effective:

```text
NEVER use ellipses
```

This one is more effective, because it says where the output goes and why ellipses cause trouble there:

```text
Your response will be read aloud by a text-to-speech engine, so never use ellipses since the text-to-speech engine will not know how to pronounce them.
```